# Pairing session: an older codebase meets Claude Sonnet 5.6

**Mira:** This repository targets a Claude model from before Claude Opus 4.7. Do we just swap in `claude-sonnet-5-6`?

**Tom:** Look before editing. This has Claude report what would break and tells it to leave the files alone:

```text
/claude-api list what breaks moving to claude-sonnet-5-6. Don’t edit code.
```

**Mira:** What should I look at myself?

**Tom:** The thinking code first. We set `budget_tokens`, which is extended thinking, the manual mode of earlier models. On Claude Sonnet 5.6, adaptive thinking is always on. The model chooses how much to think, and we influence the depth with the effort parameter, which is `medium` by default on the Claude API.

**Mira:** Our chunker assumes 750k words per million tokens.

**Tom:** That held before the current tokenizer arrived with Claude Opus 4.7. The 1M-token window of Claude Sonnet 5.6 takes roughly 555k words, or 2.5M Unicode characters.

**Mira:** Could we add `output-300k-2026-03-24` to batch jobs for longer answers?

**Tom:** That beta header raises output to as much as 300k tokens on the Message Batches API, but only for the listed models: Claude Opus 5.5, 5, 4.8, 4.7, and 4.6, Claude Sonnet 5.5, 5, and 4.6, and Claude Haiku 5.5. Sonnet 5.6 isn't among them. The number we have for it is 128K, the synchronous Messages API limit.

**Mira:** And once we've read the report?

**Tom:** Claude does the move with one command and handles the prompts with another. The second restricts fixes to behavior we confirm.

```text
/claude-api migrate this project to claude-sonnet-5-6
```

```text
/claude-api update this project’s prompts for claude-sonnet-5-6. Only fix behavior that I confirm.
```